Optilogic, a supply chain design platform available through the Claude Marketplace, lists stress-testing among its capabilities. Its listing says it can test a supply chain plan against real-world variability. Three examples of that variability are given in the listing: demand swings, delayed lead times and capacity shocks.